**Self-hosted Claude Managed Agents: how to obtain access**

Self-hosted Claude Managed Agents is reached in one of two ways, depending on your organization. If you don't have access yet, request it from your Anthropic account team. If you belong to a Claude Console organization that has already been granted access, sign in to the Claude Console at https://platform.claude.com and switch to that organization.